# How to write and iterate on a Claude Code skill (version 2.1.0 and later)

A skill extends Claude Code with reusable instructions, and its frontmatter is the block of fields at the top that configures it. These steps use features from the 2.1.0 (January 7, 2026) and 2.1.3 (January 9, 2026) releases.

**1. Pick a directory.** Place the skill in `~/.claude/skills` or `.claude/skills`. Version 2.1.0 added automatic hot-reload for both locations, so a skill created or modified there became available immediately. You can leave the session running while you edit.

**2. Decide where the skill runs.** The same release added `context: fork`, which ran a skill or slash command in a forked sub-agent context. It also added an `agent` field to specify the agent type used for execution. Replace the placeholder with the agent type you want:

```yaml
---
context: fork
agent: <agent type>
---
```

**3. Attach hooks if needed.** Hooks are actions that fire on events in a session. With 2.1.0, skill and slash command frontmatter gained hooks support, and hooks gained a `once: true` config. Agent frontmatter gained PreToolUse, PostToolUse and Stop hooks scoped to that agent's lifecycle. If you ship hooks in a plugin, 2.1.0 also opened prompt and agent hook types to plugins, which had been limited to command hooks.

**4. Treat skills and slash commands as one concept.** Version 2.1.3 merged the two to simplify the mental model, and the merge came with no change in behavior.